**Q: So once `root-cause-capa` in the claude-for-manufacturing plugin blames a vendor, the sourcing skill just starts looking for a replacement with nobody signing off?**

No. Chain 5 of the plugin, "supplier-caused escape to alternate source", gates on a human owner before the supplier-caused flag is acted on. The flag's contract treats a supplier-caused determination as a commercially significant claim, because it says that a vendor caused a defect and it starts a search for an alternate source. The approval travels inside the payload, so the consuming skill, `supplier-quote-request`, does not assume it. The required `approval_state` field is `draft`, `approved` or `rejected`. A `draft` flag is a finding to review, and only an `approved` flag starts a sourcing action.